**C# here. My Python colleagues pass `tracer_provider` to the Anthropic client. What's my equivalent?**

In C#, the way to choose which tracer provider gets the Anthropic SDK's spans is `AddSource("com.anthropic.sdk.csharp*")`. A tracer provider is the OpenTelemetry object that creates spans and passes them to your exporter.

The other SDKs name the choice as an option. Python calls it `tracer_provider`; TypeScript, Java and PHP use `tracerProvider`; Go has `option.WithTracerProvider()`; and Rust has `OpenTelemetry::tracer_provider()`. Your colleagues need the option only when they want a specific provider. By default the SDK delivers spans to the provider that the application registered, which is why their SDK calls stay the same once tracing is set up. That registration should come before the first call to be traced.